**The Life of an External Storage Resource, in Order**

The `anthropic_beta_external_storage` resource belongs to the Anthropic Terraform provider (`anthropics/anthropic`, public beta). This timeline follows it from preparation to removal.

**Before creation.** The organization sets up a bucket in its own cloud account and grants Anthropic access. For a Google Cloud Storage bucket, that access starts working 10 minutes after the grant. The delay matters because Anthropic checks the bucket as soon as a create activates the storage.

**At activation.** The read-only attribute `setup_template_version` reflects what was found at this point: the version of Anthropic's setup template whose IAM role names the storage uses. If no version was recorded, the attribute is null, as it is for storage that is not on S3 or has not yet been activated.

**At attachment.** The storage comes into use when it is attached to a workspace through `inference_data_privacy` on the `anthropic_beta_workspace` resource. From every workspace it is attached to, Anthropic writes inference data to the bucket.

**At an attempted destroy.** Storage that is in use cannot be deleted, because the API refuses the request. The destroy fails with the message from the API, and the storage stays in Terraform's state. A change that replaces the storage meets the same failure.

**While draining.** For storage whose status is `draining`, a refused delete can begin a removal that cannot be undone. The attribute `status.draining.removal_started` is then true.

**At final removal.** Once a removal has started, another destroy finishes it.